When a client's estate and tax documents sit in several different systems, an advisor lacks one organized place to start planning. Claude for Financial Advisors, from Anthropic, addresses this by giving Claude a structured picture of each client that covers summaries of trusts and wills, insights from tax returns and the full balance sheet. The connector that supplies this estate and tax view is Wealth.com.